Exporting `COMPOSE_FILE` with both Compose files and then running `docker compose up` restarts the self-hosted Claude Managed Agents stack with the release's mock sign-in provider. Run both lines in the terminal you keep for `docker compose`:

```bash
export COMPOSE_FILE=docker-compose.yml:docker-compose.oidc.yml
docker compose up --build -d
```

The export lasts only in that terminal, so any other terminal you open for `docker compose` needs the same line. The mock provider gives an administrator's token to anyone who reaches it, so limit this setup to throwaway data.